`Login expired`, when Claude Code shows it again and again, is a reason to check what else uses your saved login. One candidate is a program other than Claude Code that can use that login, such as a tool that displays your usage. Quit the program and run `/login`. If the logouts stop after that, keep the program from starting again.